A greenhouse operator exposed two of her own functions to an agent: one adjusts fan speed, the other releases fertilizer. Her backend executes whatever call arrives, and she finds that nothing screens the calls first.

In Claude Managed Agents (beta), these are custom tools, which your application runs. Their default permission policy is `always_allow`, which passes every call to the application without a check. The recommended `permission_policy` is `auto`, where the server evaluates each call. That fits the fan. Fertilizer cannot be taken back, so that tool needs `always_ask`, which holds the call for approval. `always_ask` is also right when relayed end-user text alone should not make a tool run, for example if workers' chat messages are passed to the agent.

The backend must change too. Since it does the executing, it should run only the calls that are allowed.